A missing login during setup of NVIDIA OpenShell for Claude Managed Agents is not fixed by writing an API key into the `.env` file, because the command-line tool never reads that file. The user either exports the `ANTHROPIC_API_KEY` variable or runs `ant auth login`. Both options give credentials to the `ant` CLI, the tool that the OpenShell quickstart in anthropics/claude-quickstarts uses to create its agent and environment.